**Where to get help with the TestDino connector**

Users looking for guidance on the remote MCP server can read the guide at docs.testdino.com/mcp/remote, while general documentation sits at docs.testdino.com. Support is available by email, at the address support@testdino.com. These are the help resources listed in the README of TestDino Plugins, the official plugins and integrations for TestDino.